A platform engineer named Dmitri sees his group-removal tool print "request failed" with nothing more than a status number. Support colleagues cannot tell one failure from another, and he wants the tool to report something more exact.

His tool calls Delete RBAC Group in the Claude API (`DELETE /v1/organizations/rbac_groups/{rbac_group_id}`), part of the RBAC Groups API that is restricted to Claude Enterprise organizations. This endpoint puts its specific error codes in the response body, at `error.details.error_code`. The values are `rbac_group_grants_owner_access` and `rbac_group_owner_access_unconfirmed`, both with HTTP status 400, and `sandbox_egress_restricted`, with HTTP status 403.

Those three codes are not the only ways a call can fail: like any method, Delete RBAC Group can also return the Claude API's general HTTP errors. Dmitri prints `error.details.error_code` beside the status and keeps a fallback branch for the general errors.